A dead network mount or an unsearchable parent directory can make a denied path impossible to examine, with two possible outcomes. Usually the deepest examinable ancestor is hidden instead, which blocks all reads below it and drops any carve-out that is named beneath it or resolves beneath it. If that ancestor would be `/`, nothing is mounted and the deny goes unenforced; `SRT_DEBUG` output identifies the entry and the reason. Anthropic Sandbox Runtime (srt) handles uninspectable `denyRead` entries on Linux in this manner.